Ingrid, a QA analyst, wanted one handler on several Claude Code events, so she put the names in an array and looped over it. Validation answered with `the event name passed to on() is not a string literal`.

She is writing a mod, a Claude Code plugin (v2.1.287 or later) whose `register` function attaches hooks through `on`. Claude Code finds hooks by static analysis, which `claude plugin validate` also runs, so the event name in each `on` call must be a string literal. A variable fails, and so does a loop over a list of names. She writes the calls out:

```javascript
export function register(on) {
  on('session.start', async ($, e, next) => next(e))
  on('tool.call', async ($, e, next) => next(e))
}
```

A related rule concerns the name itself. Declaring a second variable or parameter called `on` inside `register` fails validation with `"on" is declared again (shadowed)`.